`--allowedTools` is the command-line option for allowing a custom skill's script when testing with `claude -p` in Claude Code. Running a skill's script in Claude Code is a Bash tool call, which needs the user's permission, and `claude -p` can't stop to ask for it. The rule passed to the option uses the script's absolute path, and a wildcard should not come before that path, since it would approve more than intended.

```bash
--allowedTools "Bash(python3 /path/to/my-plugin/skills/render-chart/scripts/render.py *)"
```